An airline is rolling out a crew-scheduling assistant on the Claude API to all of its bases. The lead developer has gathered four requests from colleagues: request limits suited to their traffic, better pricing at their volume, a dedicated support arrangement, and changes to the contract.

All four belong in a conversation about enterprise pricing. For enterprise customers with specific needs, Anthropic can discuss:

- custom rate limits
- volume discounts
- dedicated support
- custom terms

There are two ways to start. The developer can email sales@anthropic.com, or contact sales from the Claude Console at https://platform.claude.com/spending/rate-limits. Volume discounts are negotiated case by case and might or might not be available, so the airline should treat the listed model prices as its baseline until an arrangement has been made.